Diego is storing agent conversations in a database for a support tool. His insert code assumes that the user's side of a conversation is always plain text, and it breaks whenever a list shows up in its place.

The Python Agent SDK represents user input with the `UserMessage` dataclass, and its one required field, `content`, can be either a string or a list of content blocks:

```python
@dataclass
class UserMessage:
    content: str | list[ContentBlock]
    uuid: str | None = None
    parent_tool_use_id: str | None = None
    tool_use_result: dict[str, Any] | None = None
    origin: MessageOrigin | None = None
```

The other four fields default to `None`, so Diego's columns for them must allow empty values. `uuid` is a unique message identifier. `parent_tool_use_id` is the tool use ID when the message is a tool result response. `tool_use_result` holds tool result data, passed through from the CLI unmodified. `origin` gives the message's provenance and requires Python Agent SDK 0.2.137 or later.